**I'm new to this and want Claude to sound like me. What writing should I hand over so the Small Business plugin can learn my voice?**

Your sent email is the best material. The `voice-profile.md` file in Anthropic's Small Business plugin ranks four sources by quality:

1. The owner's sent mail to customers and prospects, 15 to 30 messages. The file says of this source, "Nothing else comes close."
2. Logged CRM emails and notes.
3. The owner's website, newsletter or social posts.
4. Three examples that the owner pastes in and says they were happy with.

The resulting voice profile, a description of how you write, is then reused by the plugin's skills that write in your name.